# How to decide the payer before each request leaves your back end

Linked billing (beta, a Claude Platform OAuth feature) lets your back end choose per Claude API request whether you or a linked customer pays. Run these checks in order before setting `bill_to` to `user_profile` in `billing_policy`. They assume Anthropic hasn't limited your organization to billing customers, so paying yourself remains an option.

**1. Did the customer cause this usage?** Charge a customer only for what it and its users set in motion in your product. Your testing, your evaluations, and jobs for other customers are yours to fund. The Claude API can't check this for you, so the responsibility sits with you.

**2. Can the endpoint bill a customer?**

- `/v1/messages` (Messages API): yes, apart from requests with billable code execution
- `/v1/chat/completions` (OpenAI SDK compatibility): yes
- Message Batches: no
- Claude Managed Agents: no

Contact Anthropic support to ask for another endpoint.

**3. Is the customer actually billable?** Don't infer it from the existence of a link. An organization billed through the AWS, Google Cloud, or Azure marketplace may get through linking and then be refused on every request you bill to it.

If any answer is no, send the request with `bill_to` set to `self`, or leave out `billing_policy`.

The choice also determines which budgets apply. Once a request is billed to the customer, the spend limits you set on your organization and workspaces stop constraining it. The customer's spend cap for your app and its organization's monthly spend limit constrain it instead.